**PHP, Managed Agents: what do I need to change in my `with()` calls for Claude API version 2026-10-21? Some use named arguments, some positional.**

Remove `type` from both kinds. On beta classes whose required `type` has a single possible value, the PHP SDK's `with()` no longer accepts it:

```php
// Before
ManagedAgentsTextBlock::with(text: 'Hello Claude!', type: Type::TEXT);

// After
ManagedAgentsTextBlock::with(text: 'Hello Claude!');
```

A forgotten named `type:` makes PHP throw "Unknown named parameter". Review positional calls by hand: each argument that used to follow `type` moves up one position, so the old argument list no longer lines up with the parameters. The property is now a string that defaults to its one value.